# Worked Example: An Empty Result in Taiwan Procurement Data

**The situation.** A researcher wants to know whether a Taiwanese agency awarded a particular contract in 2012. She turns to Twinkle Hub, an independent open data service listed in the Claude marketplace. Her question fits the listing's typical uses, which include procurement and property research and fact-checking, along with legal and regulatory research, policy analysis, and tracking what an elected representative has said and proposed.

**Step 1: Check what is held.** Twinkle Hub covers Taiwan's procurement tenders and awards since 2015. Its Taiwan data also includes the real-estate transaction, pre-sale and rental registries, which this question does not need. The year 2012 falls before the procurement coverage begins.

**Step 2: Read the empty result correctly.** According to its listing, Twinkle Hub attaches to results the date range it actually holds. When nothing matches, it says that the query found nothing within the collected range. The stated purpose is to keep a user from concluding that the event never happened.

**Step 3: State the finding.** The accurate note is that no match was found within Twinkle Hub's collected range, and that procurement coverage starts in 2015. A note claiming that no 2012 award took place would go beyond the evidence.

**Step 4: Vary the case.** Suppose the question concerned 2019 and a matching award appeared. Twinkle Hub is not an official government service, so for anything with legal effect the document published by the originating agency governs.